**Four mistaken assumptions about risk detection costs**

Risk detection in self-hosted Claude Managed Agents runs checks that review agent sessions. The assumptions below are easy to make when estimating its cost, and each one is wrong.

**"The first check goes through every session we have ever run."** It does not reach that far back. The opening check has a lookback window of 28 days, and it reviews the sessions that fall inside that window.

**"Once a session has been reviewed, it never counts again."** A session can come back. The daily check picks up two kinds of sessions since the previous check: those that are new and those that have changed. An older session that changes after one check is therefore in scope for the next daily check.

**"Reviews bypass our inference provider."** They go through it. A review is a call to Claude Haiku 5.5, sent through the inference provider that your server uses to reach models, and that provider is the party that bills you for those calls.

**"Administrators have no say over how much gets reviewed."** They do. An administrator chooses which agents risk detection reviews, and narrowing that selection to fewer agents is the way an administrator brings spend down.